**Fast mode on Claude Opus 5.6: does it fall back quietly?**

*All our Opus 5.5 requests set `speed: "fast"`. If fast mode isn't offered for a 5.6 request, I figure the API ignores the setting and answers at normal speed. Correct?*

It doesn't ignore it. The `speed: "fast"` setting asks for fast mode, and when fast mode isn't available for your Claude Opus 5.6 request, that setting makes the request return an error.

Before switching from Claude Opus 5.5, check the availability of fast mode for the requests you plan to send to Claude Opus 5.6. Then find the code paths that set `speed: "fast"` and update them, leaving the setting out wherever fast mode isn't available.